## Browser isolation

Browser isolation, for the beta browser toolset (`browser_toolset_20260801`) in the Anthropic TypeScript SDK, means running the browser in one container or VM per session. That environment gets a fresh profile and no credentials. Its only mounts are the upload roots (the directories uploads may come from) and the download directory, and it shares no filesystem with other tools the model can call. The model loop, the toolset and the API key all stay outside the container or VM.